For type safety plus validation of a tool's input in a TypeScript application that calls Claude, describe the input with a Zod schema. Confirm first that the installed Zod release is 3.25.0 or newer, since that is the minimum. The schema then goes to `betaZodTool()`, exported from `@anthropic-ai/sdk/helpers/beta/zod`, which is the recommended approach for tools that the Anthropic SDK's beta tool runner executes automatically.

```typescript
import { betaZodTool } from "@anthropic-ai/sdk/helpers/beta/zod";
import { z } from "zod";

const getWeatherTool = betaZodTool({
  name: "get_weather",
  description: "Get the current weather in a given location",
  inputSchema: z.object({
    location: z.string().describe("The city and state, e.g. San Francisco, CA")
  }),
  run: async (input) => {
    return JSON.stringify({ temperature: "20°C", condition: "Sunny" });
  }
});
```